Sending Claude's Messages API a request that held `tool_use` and `tool_result` blocks once came with an extra obligation, and Anthropic lifted it on February 27, 2025. A developer passing along earlier tool calls and their results could from then on leave the tool list out. The part of the request that was no longer required in this case was `tools`.